**Q: How does the Code Modernization plugin run its heavy steps, and what happens if some of us are on an older Claude Code build?**

That depends on whether your Claude Code build has the Workflow tool. On builds that have it, five steps of Anthropic's Code Modernization plugin run as scripted multi-agent jobs that verify findings adversarially: `extract-rules`, `harden`, `assess --portfolio`, `reimagine` and `uplift`.

Older builds, which lack the Workflow tool, fall back to plain subagents automatically. Teammates on those builds do not have to switch the fallback on themselves, but the scripted multi-agent jobs are what builds with the Workflow tool get.